**How to send a first request to Claude from TypeScript**

These steps use the Anthropic TypeScript SDK to call the Claude API and print the reply.

1. Add the package with `npm install @anthropic-ai/sdk`. It serves both JavaScript and TypeScript, and TypeScript 5.0 or later is supported.

2. Put your API key in the `ANTHROPIC_API_KEY` environment variable. The client reads that variable by default, so these two constructors do the same thing:

```typescript
const explicit = new Anthropic({
  apiKey: process.env["ANTHROPIC_API_KEY"]
});
const client = new Anthropic();
```

3. Check what kind of key you hold. A personal or service account key scoped to the organization calls for one more piece: the workspace ID, set in the `anthropic-workspace-id` request header. The SDK offers a per-request option for this.

4. Call `client.messages.create` with a model, a token limit and a list of messages:

```typescript
const message = await client.messages.create({
  max_tokens: 1024,
  messages: [{ role: "user", content: "Hello, Claude" }],
  model: "claude-opus-5-6"
});
```

5. Print the text. The reply arrives in `message.content` as a list of blocks, each with a `type`. Read `block.text` only from blocks whose type is `"text"`:

```typescript
for (const block of message.content) {
  if (block.type === "text") {
    console.log(block.text);
  }
}
```

6. See how many tokens the request used. The same response object has a `usage` property with the exact counts:

```typescript
console.log(message.usage);
// { input_tokens: 25, output_tokens: 13 }
```

The numbers in the comment illustrate the shape of the object, and your own call reports the counts for that request.